A fitness studio's reporting bot keeps chat history as plain strings in a database. After Claude builds an attendance spreadsheet, the developer wonders whether every tool block must be stored too before a manager can ask a follow-up question.

For an ordinary next turn with Agent Skills in the Claude Messages API, text is enough. Skills are folders of instructions and scripts that run in a code execution container, and the container ID carries the execution state. The assistant turn can therefore hold only the earlier reply's text. With the Anthropic Python SDK, where `response1` is that reply:

```python
messages = [
    {"role": "user", "content": "Create a sample attendance dataset and analyze it"},
    {
        "role": "assistant",
        "content": "\n".join(
            block.text for block in response1.content if block.type == "text"
        ),
    },
    {"role": "user", "content": "What was the total attendance?"},
]
```

The next request sends `response1.container.id` as `id` in `container`. A response with stop reason `pause_turn` is handled differently: it is passed back as-is.